**Settings with an environment variable and settings without one**

A self-hosted Claude Managed Agents server reads its settings from one YAML file: `compose.config.yaml` with Docker Compose, or the `server.config` value of the Helm chart on Kubernetes. Many keys also have an environment variable, but some are file only.

Numeric limits typically have both forms:

| Key | Variable | Default | Bound |
| --- | --- | --- | --- |
| `git.max_concurrent_transfers` | `CMA_GIT__MAX_CONCURRENT_TRANSFERS` | `32` | minimum `1` |
| `skills.max_name_chars` | `CMA_SKILLS__MAX_NAME_CHARS` | `64` | maximum `255` |
| `skills.max_description_chars` | `CMA_SKILLS__MAX_DESCRIPTION_CHARS` | `1024` | |

The first row is the number of Git requests that one server carries simultaneously. The other two cap the length of the `name` and `description` in a `SKILL.md` file.

Two keys that have no variable deserve attention.

`git.private_hostnames` picks out the hosts from `git.allowed_hostnames` that resolve to a private address. Write each one without a port. The server connects only to the public addresses of any Git hostname missing from this list.

`agent_identity.wag.authorization_servers` supports workload authorization grants, the vault credentials of type `wag`. It lists the OAuth authorization servers to ask for an agent's access token. While it is absent, the server accepts no new `wag` credential, and calls under an already stored one fail. Grants also need the agent identity settings and entries in `mcp.allowed_hostnames`.

Each item in that list has four fields, none with a default. `issuer` and `urls` are required, and `issuer` must be exactly the issuer URL in the authorization server's metadata. `client_id` and `allowed_step_up_scopes` are optional. Supply `client_id` when the authorization server needs a registered client. There is no client secret to supply, since the agent identity signing key authenticates the client.